In a notebook on his laptop, an engineer at an e-bike maker can paste in a warranty complaint and watch Claude label its intent. His teammates ask which of the two integration styles would let them skip further engineering and use the notebook code as it is.

Neither one does. A Claude-based ticket routing script has to be wrapped in a service before it joins the support workflow, whichever design the team picks. In a push-based design, the support ticket system sends a webhook event to the routing service, which classifies the intent and routes the ticket. In a pull-based design, the code pulls the latest tickets on a given schedule and routes them at pull time. Both designs need the service wrapper, so the engineer can plan that work now and choose between push and pull by checking which APIs the ticketing system provides.